**Live settings or a snapshot from session creation**

Whether a helper's web rules follow the session's agent entirely or include a frozen layer depends on how the helper is declared in a Claude Managed Agents (beta) multiagent session. A listed agent contributes its own domain lists for `web_search` and `web_fetch`, and those lists keep the contents that its definition had when the session was created. An entry with no web settings of its own just uses the current ones of the session's agent. That entry, in the `predefined_agents` list of `subagents`, is written as:

```json
{"type": "self"}
```